**Where a tool's output goes, and in what form**

Suppose your application ran a clock function at Claude's request and got back `12:47:13`. To pass that value to Claude through the Claude API, serialize it as a string and place it in the `tool_result` block, the block that reports on an executed tool. The property reserved for the tool's output is named `content`. This Python example takes its ID from `tool_use`, the block in which Claude asked for the call.

```python
{"type": "tool_result", "content": "12:47:13", "is_error": False, "tool_use_id": tool_use.id}
```